Scaling `cma-dispatcher` to zero stops the dispatcher, which manages sandboxes in self-hosted Claude Managed Agents on Kubernetes. During an upgrade, you then wait up to 2 minutes for the running dispatcher pods to be deleted, and you delete the sandbox pods:

```bash
kubectl -n cma scale deployment cma-dispatcher --replicas=0
kubectl -n cma wait --for=delete pod -l anthropic.com/role=dispatcher \
  --field-selector=status.phase=Running --timeout=2m
kubectl -n cma delete pod -l anthropic.com/role=sandbox
```

Repeat the commands for each environment, changing nothing except the namespace after `-n`. Your servers should still be running at this point.